**Building "yesterday" for a Claude Code report in Python**

*My cron job uses `date.today()` minus one day for `starting_at`. Should I append a time or an offset like `-05:00`?*

Neither. In the Claude Code Analytics API, `starting_at` is a plain YYYY-MM-DD date that represents UTC midnight of that day, and the request returns metrics for that single day. All dates in this API are UTC, not local time, so derive the date from a UTC clock rather than the server's local calendar:

```python
from datetime import datetime, timedelta, timezone

starting_at = (datetime.now(timezone.utc) - timedelta(days=1)).strftime("%Y-%m-%d")
```

The `date` field in each record is UTC as well: `starting_at=2025-09-08` yields records dated `2025-09-08T00:00:00Z`.